A travel planner asks Claude to look up flights, hotels and weather, and one response holds three tool calls. The developer has run them with her own Python code, one of them failed, and she must now decide what to send back.

A manual tool loop on the Claude API adds two messages. First comes the assistant turn with `response.content`. After it comes a single user turn holding a `tool_result` for every `tool_use` block, each linked by a `tool_use_id` equal to `block.id`. In this code, `run_tool` is the app's own dispatcher:

```python
tool_results = []
for block in [b for b in response.content if b.type == "tool_use"]:
    tool_results.append({"type": "tool_result", "tool_use_id": block.id,
                         "content": run_tool(block.name, block.input)})

messages.append({"role": "assistant", "content": response.content})
messages.append({"role": "user", "content": tool_results})
```

A failed or skipped call still gets an entry, marked `"is_error": True`. The API rejects a history that lacks the tool-result half of a continued turn.